**Installing the Anthropic Go SDK**

*Module path and imports for the Anthropic Go SDK? I want to call Claude Managed Agents.*

Fetch the module with this command, and note the `/v2` suffix at the end of the path:

```bash
go get github.com/anthropics/anthropic-sdk-go/v2
```

The main import uses that same path, and its package name in code is `anthropic`. Client options, such as `option.WithAPIKey`, come from the `option` subpackage, which also sits under `/v2`:

```go
import (
    "github.com/anthropics/anthropic-sdk-go/v2"
    "github.com/anthropics/anthropic-sdk-go/v2/option"
)
```

After that, `anthropic.NewClient()` builds a client. The Managed Agents calls hang off its `Beta` namespace, for example `client.Beta.Agents.New`, `client.Beta.Environments.New` and `client.Beta.Sessions.New`, and each of those takes a `context.Context` as its first argument.